**What's the shortest Python SDK check that my new Enterprise Admin API key can read Claude Enterprise spend limits?**

Put the key, which needs the `read:spend_limits` scope, in the `ANTHROPIC_API_KEY` environment variable and run this Spend Limits API call:

```python
client = anthropic.Anthropic()

effective_limits = client.beta.organization.spend_limits.effective.list(limit=20)

for effective_limit in effective_limits:
    scope = effective_limit.scope
    if scope.type == "user":
        amount = effective_limit.amount or "unlimited"
        print(f"{scope.user_id}: {effective_limit.period_to_date_spend} of {amount}")
```

It lists every member's effective monthly spend limit and period-to-date spend. The loop checks `scope.type == "user"` before reading `scope.user_id`, and `effective_limit.amount or "unlimited"` handles a null amount, which means no limit. Both printed values are strings in minor currency units (cents for USD), so `"50000"` is $500.00.